**Lab notebook: sorting credentials by owner**

*Goal:* decide which Claude credentials in our `limited` cloud sandboxes (Claude Managed Agents, beta) belong to someone else.

**09:10.** Copied the **Organization ID** of the organization that runs our sessions from the Claude Console, at platform.claude.com/settings/organization. Every owner ID gets compared with this value. A mismatch means another organization's key, unless the owner is on our trusted list and the key isn't a Claude Code routine token.

**09:30.** Search results:

| Strings | Credential type | Hits |
| --- | --- | --- |
| `ANTHROPIC_API_KEY`, `sk-ant-`, `claude_code/routines` | API keys, routine tokens | 2 |
| `ANTHROPIC_AUTH_TOKEN`, `ANTHROPIC_PROFILE`, `fdrl_` | Claude API access tokens | 1 |
| `ANTHROPIC_ENVIRONMENT_KEY`, `ANTHROPIC_WORK_SECRET` | Self-hosted worker credentials | 0 |

The access token stays in scope, since credentials other than API keys can also fail on the restricted calls.

**10:15.** For the API key and the access token, I called the Claude API from my laptop, outside the sandbox, and read the `anthropic-organization-id` response header. The token's ID matches ours. The key's ID doesn't.

**10:40.** The remaining hit is sent to a `/v1/claude_code/routines/` URL, so I sent no request: a valid one starts a run. A routine token belongs to the claude.ai organization that owns the routine. I could switch to that organization and read the ID in claude.ai > Settings > Account, but asking the routine's owner was quicker. Another mismatch.

**11:05.** Could we trust the API key's owner? No. We run on Claude Platform on AWS, and the trusted organizations list is unavailable there. It is equally unavailable with HIPAA readiness turned on, on Claude Models on Google Cloud (Anthropic managed), and for K-12 schools or districts. The calls behind both mismatched credentials move out of the sandbox.